Once a new connect token is stored on a Docker Compose host of a Claude Enterprise MCP tunnel, an additional tunnel client is needed to read it. Three commands in one shell do this: save the current container ID, bring up another client, and identify the newcomer by filtering out the saved ID.

```bash
OLD=$(docker compose ps -aq tunnel-client)
docker compose up -d --no-deps --no-recreate --scale tunnel-client=2 tunnel-client
NEW=$(docker compose ps -aq tunnel-client | grep -v "$OLD")
```

The service scaled to two containers is `tunnel-client`.